`CMA_SERVER__SHUTDOWN_DELAY`, written `server.shutdown_delay` in the settings file, takes a duration: a number with a unit, such as `30s`. A self-hosted Claude Managed Agents server that receives a stop signal keeps serving for that long, and its readiness probe answers `not_ready` during the wait. The default is `0s`, and the largest accepted value is `5m`.

```yaml
server:
  shutdown_delay: 30s
```